**Should I append "contact the security team for an exception" to every `deny_reason` my Inference hooks server returns?**

You don't need to, because Inference hooks have a separate place for that text. When your AI security server returns a `deny` verdict, the request is rejected and the user sees a blocked-by-policy message built from two parts, in this order:

1. The per-request reason from the verdict's `deny_reason` field.
2. A standing message that administrators of your Claude Enterprise organization configure, such as who to contact or where to request an exception.

If no standing message has been configured, a built-in default directs the user to contact the administrators. Each denial is also recorded in your organization's Activity Feed.